A Google Cloud developer who wants Claude Managed Agents, or who needs room for Messages and Token Counting requests up to 32 MB, finds both on the platform that Anthropic operates, called Claude Models on Google Cloud (Anthropic managed). The other choice on the same cloud is partner-operated and has a 30 MB request limit. It is called Claude Models on Google Cloud (Google managed). Since the size limits are platform-specific, verify them against the chosen platform's documentation.